**Recommended learning path in the Zoom plugin's Video SDK Windows samples guide**

The samples guide in the Video SDK Windows skill of the Zoom plugin for Claude recommends studying five of Zoom's official sample applications in a set order:

1. VSDK_SkeletonDemo, a minimal session join
2. VSDK_getRawVideo, for video capture
3. VSDK_getRawAudio, for audio capture
4. VSDK_sendRawVideo, for video injection
5. VSDK_sendRawAudio, for audio injection

The guide labels the first step "Start Here", and it places both capture samples ahead of the two injection samples.